Say you call a pre-4.5 Claude model and get a validation error because `max_tokens` added to your input tokens is larger than the context window. That is the default for models earlier than Claude 4.5. You may prefer that the Claude API accept the request and, if generation reaches the window's limit, end it with `stop_reason: "model_context_window_exceeded"`, as Claude 4.5 and newer models do. To opt in, send the beta header `model-context-window-exceeded-2025-08-26`.